Counting the tickets each support agent resolves per day or hour, before and after a routing change, shows whether the new system helps; a gain of 10–20 percent is the target. The average expense of resolving one ticket should move the other way, and while no single benchmark fits everyone, many organizations seek a cut of 10–15 percent. For ticket routing with Claude or without an LLM, these criteria are named agent productivity and cost per ticket.